**What happens after the Rystad numbers arrive**

I'm fairly new to this, so sorry if it's obvious. Once the Rystad Energy - Ask Data plugin fetches figures, I assume Claude can actually work with them, like compare them or make a chart, and I don't just get a raw dump. Is that right?

That's right. Rystad Energy - Ask Data is a Claude marketplace plugin that queries Rystad Energy's data cubes, the company's proprietary datasets, and its listing says it lets Claude explain, compare and chart the results. All of that happens in the same conversation where you asked the question. After a query returns figures from a cube such as UCube or PowerCube, you can ask Claude to explain what they show, set them against other results, or chart them.